**The `apiKeyHelper` setting in Claude Code**

`apiKeyHelper` is a Claude Code setting that runs a shell script and uses the script's output as the credential. It is intended for dynamic or rotating credentials, for example short-lived tokens fetched from a vault. In Claude Code's order for choosing among credentials it is fourth: cloud provider credentials, `ANTHROPIC_AUTH_TOKEN`, and `ANTHROPIC_API_KEY` rank above it, while `CLAUDE_CODE_OAUTH_TOKEN` ranks just below it.